**Organization settings > Desktop 3P** holds the Enterprise Admin Console pages where an admin saves settings for Claude Desktop. Claude Code follows some of those fields too. Once developers sign in to the organization from Claude Code, the values saved for Claude Desktop also apply in the terminal. An admin should therefore open these pages before turning on sign-in from Claude Code and check that each value works for developers, because several fields change what developers can do or what the organization collects from them.